When one automated loop owns an agent and keeps it matched to stored definitions, as a CI sync job does, Claude Managed Agents (beta) lets it skip the version check. The loop leaves the optional `version` field out, and the update goes through regardless of the agent's current version. Should another update race it on the same field or `metadata` key, the later write replaces the earlier one, and no error reaches either side. A Python call of this kind:

```python
client.beta.agents.update(agent.id, description="Writes and reviews code.")
```